In the CSS of the build-dashboard skill, part of Anthropic's Data Analyst plugin, three variables set the background layers and three set the text colors. `--bg-primary` is the page background, `--bg-card` is the white used for cards, and `--bg-header` is the dark color behind the dashboard header. For text there is a primary color, a secondary color and a white meant for dark surfaces.

```css
:root {
    /* Background layers */
    --bg-primary: #f8f9fa;
    --bg-card: #ffffff;
    --bg-header: #1a1a2e;

    /* Text */
    --text-primary: #212529;
    --text-secondary: #6c757d;
    --text-on-dark: #ffffff;
}
```